**Terraform messages that need care in Google Cloud storage setup**

Three Terraform messages have specific fixes in customer-owned storage setup for Enterprise Frontier Safeguards (beta). "Instance cannot be destroyed." and "organization_id differs from the value that Terraform's state keeps" both call for the first apply's values. If that apply's `organization_id` was wrong, change nothing and contact your Anthropic account team. A grant that "is tainted, so must be replaced." means you don't apply the plan. Run `terraform untaint` with the grant's address if the grant is in Google Cloud. If it isn't, run `terraform state rm` with the address and apply again.